**Q: If my wrapper writes to the Claude config directory, does it affect other sessions on the runner? And I assume it's wiped when the session ends.**

Writes don't affect other sessions, but the directory isn't wiped by default. In Claude Code self-hosted environments (public beta, Team and Enterprise plans), `CLAUDE_CONFIG_DIR` points to a per-session config directory. It's written at session start from a snapshot of the runner host's config, which the runner captures when the runner itself starts up. Anything you write there is isolated to that session.

After the session ends, the directory remains under `<base-dir>/_sessions/`, where `<base-dir>` is the runner's base directory, unless you start the runner with `--remove-session-state`.